# What a Claude Code mod is and how one reaches a user's machine

A mod is a Claude Code plugin whose code runs inside Claude Code itself, with the permissions of the user who installed it and without a sandbox. That position gives it more reach than the other parts of a plugin. Every prompt and every tool call passes in front of it, it can alter either one, and it can allow or deny a tool call before the user is shown a permission prompt. Mods are on by default in Claude Code v2.1.286 and later.

A mod gets to files, processes, and the network through the mods API, which appears as `$` in its code, as in `$.fs.read`. The shell command `claude plugin validate` reads those uses, and Claude Code won't load a mod that uses the API in a way the command can't read.

Which mods a user can load follows from the plugin controls the organization has already deployed.

**No controls.** Three routes are open: any marketplace, any directory passed with `--plugin-dir`, and a mod Claude writes during a session.

**A marketplace allowlist alone.** The marketplaces shrink to the allowed ones, but `--plugin-dir` still accepts any directory. A mod Claude writes mid-session loads only if the allowlist has the `skills-dir` entry.

**An allowlist plus `disableSideloadFlags`.** Of those three routes, only the allowed marketplaces are left.

Two more routes exist at all three levels. A plugin synced from claude.ai can contain a mod, and so can a skills-directory plugin, unless the allowlist omits `skills-dir`.